`client.beta.sessions.events.send` is how the Python SDK reaches the Claude Managed Agents endpoint `POST /v1/sessions/{id}/events`. The method lives in the SDK's `beta` namespace. Its first argument is the session ID, and its `events` argument is a list:

```python
client.beta.sessions.events.send(
    session.id,
    events=[
        {
            "type": "system.message",
            "content": [
                {"type": "text", "text": "Quote all prices in euros."},
            ],
        },
    ],
)
```

This example sends one event, but a single request can hold more than one. A tool result event followed by a `system.message`, the event that appends system-level context, is one such combination.